**Avoiding a wasted reference-to-video render in QuickDesign**

About 250–500 credits is what the QuickDesign skill (anthropics/claude-plugins-community) gives as the price of a Seedance R2V, or reference-to-video, generation. An image edit costs roughly 12 credits by comparison, and the skill puts the waste at 50× the cost when an incorrect first frame is chained into R2V. For that reason it settles the first-frame composition in the cheaper image step and feeds the result to Seedance afterwards. The model used for that step is Nano Banana 2, identified as Gemini 2.5 Flash Image.